**The `auth` field in a Claude Tag credential update**

`auth` (`Auth` in the C# and Go SDKs) is where a Bundle credential's secret goes in the Claude Tag API, which is in beta for Claude Enterprise organizations only. An update must include the secret there in two cases: it lets the credential match more requests, or it changes another field of `auth`. Otherwise the API returns status `400` with `credential_auth_required`:

```text
auth: must include the secret in an update that lets the credential match more requests or changes another field of auth
```

Send the update again with the secret.